Keeping a production agent stable while its custom Agent Skill continues to receive updates takes one setting on the Claude API: name an exact version ID instead of tracking the newest upload. This is called pinning, and it is done through `version` in the Messages request's `container`. A Python example, where the `skver_` value identifies the version to run:

```python
container = {"skills": [{"type": "custom", "skill_id": "skill_01AbCdEfGhIjKlMnOpQrStUv", "version": "skver_01AbCdEfGhIjKlMnOpQrStUv"}]}
```